Claude Code self-hosted environments, a public beta for Team and Enterprise plans, run cloud sessions on the organization's infrastructure from several surfaces. Supported starting points are claude.ai/code, the mobile and desktop apps, cloud scheduled tasks, and the terminal, using either `claude --cloud` or an `--environment` dispatch. Claude Security and Code Review sessions don't route to self-hosted environments yet, and support for those two surfaces follows separately.